Before detaching something from a Claude Managed Agents (beta) session, an application can check what the session has. A `GET` on `/v1/sessions/{session_id}/resources` lists the attached resources and is called ListResources. Appending `/{resource_id}` narrows the `GET` to one resource, which is GetResource. Switching the method on that longer path to `DELETE` takes the resource off the session, and this last call is DeleteResource.